# Decision guide: a manifest or `"resources": "dynamic"`

An author of an MCP server that uses the Skills extension (`io.modelcontextprotocol/skills`) describes each Agent Skill's files in one of two ways. The skill entry, which `skills/list` and `skills/get` return, either carries a manifest with file URIs and digests or marks its resources as dynamic.

**Publish a manifest when the files have stable bytes.** Unless a skill's resources are declared `"dynamic"`, the server must keep all frontmatter fields and publish a complete manifest calculated from the bytes it serves. A host that persists a user's approval must tie it to the full set of file URIs and digests. Editing, adding, or removing a single file revokes that approval, and the host has to obtain it again before loading or executing. A code review skill with a fixed checklist file fits this model, and each checklist update revokes any approval stored for it.

**Declare dynamic resources when content is generated and has no stable digests.** The entry then contains this field:

```json
"resources": "dynamic"
```

Three consequences follow:

- A host is allowed to decline the skill.
- A host that accepts it must still verify the frontmatter.
- A host that accepts it must not treat a stored approval as covering arbitrary future content.

**What a manifest does not provide.** Digests let a host confirm that the files it received are consistent with the server's manifest. They do not establish trust in what the files say. Choosing a manifest makes changes detectable, but it does not vouch for the instructions inside the skill.